**How the access token reaches your API, and in which places**

Requests from Claude to your APIs arrive with an `Authorization: Bearer` header holding the access token your authorization server issued, provided the host is among the **Allowed hosts**. The component that adds the header is Agent Proxy. Reach is set by the bundle selected during setup, because the connection applies wherever its bundle does. Pick that bundle knowing that Claude Tag allows one connection per token endpoint per organization, in one bundle only. All of this describes the connection that results from connecting an authorization server.